A site reliability engineer at a logistics company is building a dashboard that counts failed code runs by cause. Before drawing the chart, she needs to know how many categories to expect and how each is spelled.

The Claude Messages API defines these causes in the `CodeExecutionToolResultErrorCode` type, which has four possible values:

- `"invalid_tool_input"`
- `"unavailable"`
- `"too_many_requests"`
- `"execution_time_exceeded"`

Four buckets with those exact strings cover the whole type. If her dashboard also tracks bash runs, it needs a separate list. The related type `BashCodeExecutionToolResultErrorCode` has five values: the same four plus `"output_file_too_large"`. That fifth value is not part of `CodeExecutionToolResultErrorCode`, so it belongs only in the bash chart.